The coordinator of a community college's tutoring center is writing a help page for students who will join sessions from whatever computer they have. She needs to tell them how recent a browser must be for plain seeing and hearing to work.

The tutoring app runs on the Zoom Video SDK for Web, which is used to build custom video experiences in the browser. According to the browser compatibility table in the Zoom plugin's Video SDK web reference, found in the anthropics/knowledge-work-plugins repository, video and audio have the same minimum versions. Both are supported on Chrome 80+, Firefox 75+, Safari 14+ and Edge 80+.

Her help page can list those four minimums for video and audio together. Screen sharing and virtual background have their own rows in the table, and their Safari entries differ, so Safari 14+ shouldn't be promised for those features.